**Why a deployed gateway address or key helper may have no effect**

Suppose an administrator pushes a Claude Code managed settings file containing `apiKeyHelper` and `ANTHROPIC_BASE_URL` for an LLM gateway, yet the helper command or the gateway address no longer seems to be in effect. One cause to check is a second channel of administrative settings. When the organization also uses server-managed settings, those can win over the file that was pushed to the machine, and the file's gateway address and key helper can cease to apply.